`last_id` and `first_id` are the response values that move a client through the Activity Feed of Anthropic's Compliance API. Sending `last_id` as `after_id` fetches the next page, which holds older entries because activities sort newest first. Sending `first_id` as `before_id` goes back to the previous page. The parameter chooses the page direction, while the endpoint's sort order determines the direction in time. Chats, for example, sort oldest first.

```bash
# LAST_ID is the last_id from the previous response.
curl --fail-with-body -sS -G \
  "https://api.anthropic.com/v1/compliance/activities" \
  -H "x-api-key: $ANTHROPIC_COMPLIANCE_ACCESS_KEY" \
  -H "anthropic-version: 2026-10-21" \
  --data-urlencode "limit=2" \
  --data-urlencode "after_id=$LAST_ID"
```